**`always_ask` in the Sentry autofix quickstart**

`always_ask` is a tool permission in Claude Managed Agents under which a session stops and waits for someone to answer before the tool call goes ahead. In the Sentry autofix quickstart (`managed-agents/sentry-autofix` in `anthropics/claude-quickstarts`), sessions are started by a Sentry webhook and nobody watches them. Its README lists this as a known limitation: if a tool permission drifts to `always_ask`, the session parks, because there is no one to answer it, and no pull request opens for the Sentry issue.